Rosa manages a multi-specialty clinic and has been asked to bring a short list to the next board meeting: which everyday jobs could an AI model realistically take on? She wants concrete tasks, not a vague promise. Anthropic's healthcare solutions page gives her four use cases for Claude. The first is prior authorization, where Claude flags documentation gaps and drafts requests for review. The second is insurance claims appeals processing, for both providers and payers. The third is care coordination and patient messaging triage, sorting incoming messages by urgency. The fourth is ambient scribing for clinical documentation, meaning notes generated from a visit recording, which Anthropic frames as something health startups build on Claude's Developer Platform. Rosa can present the four as Anthropic's own highlighted examples and match each to a department in her clinic.